**Q: Linking Google Cloud for the Cyber Verification Program. I was about to paste in our project number. That's the identifier it wants, right?**

No, enter the project ID. The Verification Portal asks for the Google Cloud project ID, not the project number, when you link an account for Anthropic's Cyber Verification Program (CVP).

Open Linked accounts at portal.anthropic.com/linked-accounts, select "Link account," and choose Google Cloud. Once the project ID is entered, the setup step is to run the `gcloud` command that the portal shows you. Then select "I've granted access," followed by "Verify." With the project linked, go to the Programs page, choose "Cyber Verification Program," and click "Apply."